Only one of three settings needs a union wrapper when a Go program configures tool-result clearing, a Claude API context edit under the beta `context-management-2025-06-27`. Two are written directly as structs with a `Value`: these are `Keep` and `ClearAtLeast` on the Anthropic Go SDK's `BetaClearToolUses20250919EditParam`. The third is set by choosing a variant such as `OfInputTokens`, which takes a pointer, and that field is `Trigger`. Sample numbers appear here:

```go
edit := &anthropic.BetaClearToolUses20250919EditParam{
    Keep:         anthropic.BetaToolUsesKeepParam{Value: 3},               // plain struct
    ClearAtLeast: anthropic.BetaInputTokensClearAtLeastParam{Value: 5000}, // plain struct
    Trigger: anthropic.BetaClearToolUses20250919EditTriggerUnionParam{ // union
        OfInputTokens: &anthropic.BetaInputTokensTriggerParam{Value: 30000},
    },
}
```